The line below, in the log of a self-hosted Claude Managed Agents server, reports that the server found a credential for its inference provider, the service that receives its model calls. This example is for Amazon Bedrock:

```text
level=INFO msg="upstream credential resolved" provider=bedrock
```

Look for it after you change the provider settings and restart your servers. Its scope is narrow, because it doesn't prove that your account has any particular model enabled. A model that's missing becomes visible only when the first turn that uses it returns a `session.error`.